`anthropic-beta: analytics-usage-cost-2026-08-24` is the beta header for Claude Platform's Usage and Cost Analytics API, which reports an organization's historical token usage and cost. It belongs on every request, to the usage endpoint and the cost endpoint alike, because the API is in beta.

```text
anthropic-beta: analytics-usage-cost-2026-08-24
```

An `anthropic-version` header has to travel with it each time. Code that goes through the SDK or the `ant` CLI sets neither by hand, since those tools send both headers.